# Glossary: Claude Enterprise plugin distribution terms

These terms come from the Plugins API. It is available to Claude Enterprise organizations only, not to Claude Console organizations or to organizations with HIPAA readiness enabled.

**Content scanning.** An organization setting in claude.ai. With it on, newly stored plugin versions are scanned, except some that claude.ai exempts, and each result appears in `content_scan`. Organizations using customer-managed encryption keys or zero data retention are not offered scanning.

**Installation setting.** The control over who can use an organization-owned plugin. The four values, from most to least permissive:

| Value | Effect for members |
| --- | --- |
| `required` | Installed; members cannot remove it |
| `auto_install` | Installed; members can remove it |
| `available` | Installable on request |
| `not_available` | Hidden |

The value travels in `installation_preference`. Plugin and marketplace objects carry it in `organization_installation_preference` and `default_installation_preference`.

**Pin.** The state reported as `served_version_pinned: true` on an organization-owned plugin. Three actions create it: choosing a version with `POST /v1/organizations/plugins/{plugin_id}`, an administrator choosing a version in claude.ai, and a publish into the plugin by a member or administrator that goes through. Unpinning is impossible. Each of the three actions can later pin the plugin again, to the same version or a different one.

**Served version.** The version members receive, identified by `served_version_id`. It can differ from the newest version, `latest_version_id`.

**Share.** The control over who can use a member-owned plugin, which lives in one member's personal marketplace. The owner creates shares in claude.ai for every member, a group, or named members. `GET /v1/organizations/plugins/{plugin_id}/shares` lists them, and the API cannot change them. If the organization has switched off a kind of sharing in its claude.ai settings, shares of that kind stay listed but give nobody access while it is off. The list does not reveal that setting.